**Claude Code HIPAA settings example: required versions**

The HIPAA settings example, a pair of sample `managed-settings.json` and `managed-mcp.json` files in the anthropics/claude-code GitHub repository, states two minimum versions. Claude Code must be v2.1.285 or later. For the Code tab and for Cowork, Claude Desktop must be v2.19675.0 or later. The requirement appears in `examples/settings/README-hipaa.md`.